**Q: My script juggles three separate `claude -p` reviews, and my follow-up prompt keeps landing in the wrong one. What am I doing wrong?**

You are probably using `--continue`. In Claude Code's non-interactive mode, that flag always selects the most recent conversation, so with several conversations it goes to the newest rather than the one you meant. Record each conversation's session ID when you start it, then address it with `--resume`:

```bash
api_review=$(claude -p "Review the API code" --output-format json | jq -r '.session_id')
db_review=$(claude -p "Review the database code" --output-format json | jq -r '.session_id')

claude -p "Continue that review" --resume "$api_review"
```

The last command continues the API review even though the database review started later. `--output-format json` makes Claude Code print JSON, and `jq` pulls the `session_id` field out of it.